**Q: I'm new to this and keep hearing "AI center of excellence." What is one, and what does it do all day?**

A: In Anthropic's Enterprise AI Transformation Guide, a center of excellence is a specialized team dedicated to sustaining and expanding an organization's AI capabilities. The guide gives it three jobs. It develops best practices for implementation across functions, which keeps approaches consistent and knowledge shared. It provides technical support and troubleshooting when users run into challenges. It also systematically experiments with new use cases. The guide counts these centers, along with structured training programs and governance that scales with adoption, among the requirements for moving from pilots to enterprise-wide transformation.